**Defer a GitHub MCP toolset but send no tool search tool. Does the agent keep using the server?**

In Anthropic's measurement it didn't. On August 19, 2026, Claude Sonnet 5 ran a 20-issue triage job with a public GitHub MCP server attached through the MCP connector, and the requests included no tool search tool. With the toolset loaded, each of three runs called the server's `issue_read` tool 3 or 4 times. With the toolset deferred, none of the three runs called any server tool.

Cost fell 20%, from $0.70 to $0.56 per run, and both arms answered 17, 16 and 16 issues correctly. That job scored the same without the server's tools, so test separately if yours depends on them.